`"drop_block"`, a value of `thinking.block_binding.prefix_mismatch_behavior`, tells the Claude API to discard thinking blocks that fail the prefix check, meaning blocks whose preceding content changed after Claude wrote them. Token counting on the Claude API accepts this setting under the beta header `anthropic-beta: thinking-binding-controls-2026-08-01`. Any block dropped during counting is left out of the number returned, so the total reflects the conversation without it. The response doesn't identify those blocks, since token counting returns no `input_transformations` array.